**Warehouse metrics inside a team discussion with Claude Tag**

Claude Tag is used by adding @Claude to a team channel. When it is connected to the team's data warehouse, it changes who can get a number during a discussion. Anyone in the channel can ask for a metric in the thread, whether or not they write SQL, and the answer comes back in that thread as a chart while the conversation is still under way.

Two things arrive in response to such a request. Claude runs a query against the warehouse, then posts the resulting chart and the query itself, each as an artifact in the thread. The query is there so that the people who own the metric can see how the number was counted. A person with no SQL can make the request, and a colleague responsible for the metric can inspect the method behind the result in the same place.

Reading the query is part of using the feature properly. It shows what was counted and what was left out. A signups chart, for instance, may or may not include reactivated accounts, and opening the query is how to find out. If the team counts the metric differently, the right response is a reply in the thread that says so.

A warehouse connection is what allows Claude Tag to query the team's warehouse, but charting does not depend entirely on one. With no warehouse connected, Claude can build a chart from numbers that people have posted in the channel. Request volume in a triage channel is one example of data that can be charted this way.